**Instructions on the file server never arrive**

Wei administers workstations for a small design studio. He put the team's coding instructions on the office file server at `\\server\share` and linked each project's `CLAUDE.md` to it. Claude behaves as if the instructions aren't there.

Claude Code deliberately doesn't follow that link. When a symlink for `CLAUDE.md` (the persistent instructions file) or in `.claude/rules/` (the folder of rule files) points at a network path, the linked instructions don't load. This covers UNC shares like Wei's, as well as paths under `/net` or `/Network`. The reason is that looking up such a path can contact the host it names.

Wei needs the instructions at a location that isn't a network path, such as files committed in each project. One exception matters to his colleague who uses WSL: `\\wsl$` paths don't count as network paths.